**I left a huge Claude Code conversation sitting in VS Code and it seems to have been summarized while I was away. I thought that couldn't happen with telemetry off. What's going on?**

That is idle compaction. Claude Code 2.1.314 (October 30, 2026) brought it to VS Code and to the Code tab in Claude Desktop. When a conversation of 200K+ tokens is left idle, it gets summarized, and your next message uses that summary if the prompt cache has expired.

Telemetry being off does not prevent it: the same release changed idle compaction to also run for subscribers who have telemetry turned off. Version 2.1.314 also extended it to Bedrock, Vertex, Foundry and LLM gateways, where it runs once the one-hour prompt cache is on.